Every night, a verified organization's dependency-audit product sends thousands of independent package summaries to Claude Mythos 5.1. The reports are read the next morning, yet the developer sends each request at full price and the finance team wants a smaller bill.

The base price of Claude Mythos 5.1 is $10 per million input tokens and $50 per million output tokens. The Batch API gives a 50% discount on both input and output, bringing those figures to $5 and $25 per million tokens.

Suppose one night's run uses 20 million input tokens and 2 million output tokens. At base prices that is $200 plus $100, or $300. Submitted through the Batch API, the same tokens cost $100 plus $50, or $150. Claude Mythos 5.1 is available only to organizations verified through Anthropic's verification programs.